To get Claude Code search working again when the bundled `ripgrep` binary can't run on your machine, replace that binary with a system copy. Two things are needed, in order. Begin by installing the `ripgrep` package for your platform, for example with `brew install ripgrep` on macOS. After that, direct Claude Code to the installed package by giving `USE_BUILTIN_RIPGREP` the value `0`.